**Why the Apollo program's profile read "1960 – unknown"**

In the example output of the Claude Cookbook's Python knowledge graph guide, `claude-sonnet-5-5` left the Apollo program's end as "unknown", writing "The sources do not state an exact end date for the program." For Kennedy Space Center it produced "1968 – ongoing". Both values use placeholders that the request explicitly permits instead of a YYYY or YYYY-MM date, and the request also says "Do not invent facts not supported by the excerpts." These grounding instructions live in the entity summarization template, `SUMMARIZE_PROMPT`.